After trimming the abilities of a tasting-notes agent, a wine club's developer expects the change everywhere. The newsletter job still uses the removed tool, and so does the coordinator agent that hands work to the tasting-notes agent.

In Claude Managed Agents (beta), updating an agent does not move version pins. She has two places to fix.

First, a deployment pins an agent version, so she points each deployment, including the newsletter's, at the new version.

Second, an agent that names the updated one in the `predefined_agents` list of its `subagents` or `workflows` keeps the version it pinned. The field is `predefinedAgents` in Java and PHP and `PredefinedAgents` in C# and Go. The coordinator therefore needs its own update. Sessions that already exist are a separate matter, because an agent update reaches only new sessions.